**Q: My understanding is that everything in the Parallel plugin for Claude works with no login, cited research reports included. Is that right?**

No, that holds for only part of it. The Parallel plugin's listing in the Claude marketplace says you can search the web and read pages without an account, so those two activities need no login. Deep research with citations is different: the listing says "Sign in for deep research with citations."

In practice, running a web search or having Claude read a public page through Parallel is open to someone who hasn't signed in, while the deep research feature that comes with citations requires signing in first.